Kenji tested automated review on three old buggy pull requests and is puzzled. The summary counts four bugs, and one that a review clearly mentioned is scored as missed.

He is reading the Recall line from Claude Code's `/eval-builder` (public beta, v2.1.346 or later, Claude subscription):

```text
Recall      3 of 4 findings caught
```

Recall shows how many of the known bugs `/code-review` caught. Each bug is one finding, and a pull request can have more than one, which explains four findings from three pull requests.

A mention alone doesn't earn credit. A bug counts as caught when more than half of its pull request's reviews give it a severity of important. With the default three reviews per pull request, that means at least two. Kenji can ask Claude which bug was missed and why.